**Q: How should I lay out a rate limit status line in Claude Code so it looks fine whether or not there's usage data?**

Start with the model name in brackets, collect only the segments that have values, and join them after a pipe. The candidates are `5h:` for the rolling five-hour percentage, `7d:` for the weekly percentage, and `spend:` for a Claude apps gateway spend limit. In Python, with `parts` as the list of available segments and `model` as the display name:

```python
if parts:
    print(f"[{model}] | {' '.join(parts)}")
else:
    print(f"[{model}]")
```

With no data you see only the bracketed model name. That happens before the first API response, and for anyone who is neither a claude.ai Pro, Max, or Ultra subscriber nor behind a gateway with spend limits, since `rate_limits` is absent then.